Developers at a healthcare software vendor like typing `opus` in Claude Code instead of a full model name. Their administrator has routed one specific Opus model at the company's LLM gateway, and he has been telling people to memorize its full ID so that upgrades don't move them to another model.

The `ANTHROPIC_DEFAULT_*_MODEL` variables let them keep the short name. Each Claude Code version has its own built-in target for aliases such as `opus` and `sonnet`, and an upgrade can change it. Setting the matching variable fixes what the alias resolves to across versions:

```bash
export ANTHROPIC_DEFAULT_OPUS_MODEL="<model-id>"
```

He replaces the placeholder with the model name his gateway routes. The model that new sessions start on is a separate setting, `ANTHROPIC_DEFAULT_MODEL`, which requires Claude Code v2.1.236 or later.